A freelance event planner looks at four chores left for Friday: a post-conference report that needs revising, scrappy notes from a client call that should become a proper proposal, a venue's draft agreement that was shared with him, and a client's feedback that touches nearly every page of a long planning document. All four files are in Google Docs, and he asks himself whether connecting them to Claude would suit work like this.

The Google Docs listing in the Claude marketplace names these same cases. It describes the connection as useful for revising reports, for turning rough notes into a polished draft, for reviewing a document that someone shared with the user, and for applying feedback across a long document. The connection lets Claude read and edit documents. To use it, the planner selects "Add to Claude" on the listing and links each of the four documents.